**Our traffic goes through an LLM gateway set with `ANTHROPIC_BASE_URL`. A teammate says tool search gets disabled in that setup unless we opt in. Is she right?**

She is describing older behavior. Before Claude Code v2.1.304, the Claude Agent SDK disabled tool search behind an `ANTHROPIC_BASE_URL` gateway unless the `ENABLE_TOOL_SEARCH` environment variable was `true`, `auto`, or `auto:N`. Now tool search, which lets the agent discover and load tool definitions on demand, is on by default behind such a gateway, and there is nothing to set. One caveat remains: the gateway itself may reject tool search. If you are still on a version earlier than v2.1.304, her advice applies and you need one of those three values.